Realized gains and losses do not have to be split across two accounts when ERP rules are set up on Tres Finance. Some users may want one combined Realized Gain/Loss account instead, and such an account typically has the type `other_expense`. The question of one account or two is to be asked every time, during gap analysis. That instruction to Claude comes from the TRES Finance plugin's `tres-erp-rule-suggestions` skill.